Before approving a design in which a Java service hands temporary credentials to a menu-translation function, a restaurant group's lead engineer asks two questions: what exactly gets handed over, and whose permissions matter?

On Claude Platform on AWS, the answer to the first is a short-term API key, a time-limited token sent as `Authorization: Bearer <token>`. AWS publishes token-generator libraries for JavaScript, Python and Java, each of which reads AWS credentials through the standard provider chain and returns such a token.

The permissions belong to the principal whose credentials generate the token. It needs what API key authentication requires: the same IAM permissions as principals that sign with Signature Version 4 (SigV4), plus one more action.

- `aws-external-anthropic:CreateInference` on the workspace
- `sts:GetWebIdentityToken`
- `sts:TagGetWebIdentityToken`
- `aws-external-anthropic:CallWithBearerToken`, the addition for API keys